# The life of a piece of reasoning on Claude Opus 5.6

Reasoning on the Claude API is carried in thinking blocks, which an application sends back as part of the conversation history. Following one conversation from start to finish shows four rules at work.

**Arrival.** Suppose the conversation began on another model. Claude Opus 5.6 can use reasoning from Claude Opus 5.5, Claude Sonnet 5.6, Claude Haiku 5.5 and earlier models in those three classes. The Claude Fable and Claude Mythos families are narrower: only Claude Fable 5.2 and Claude Mythos 5.2 hand their reasoning over.

**Display.** When Claude Opus 5.6 reasons about a new turn, the thinking summary is delivered after the reasoning has finished. An interface that streams summaries needs another progress signal, or it can swap the summaries for thinking titles, which are in beta. LiteLLM users, and anyone whose client waits for text, should raise the timeout.

**Persistence.** On the next turn, the earlier thinking blocks remain in context and are counted as input tokens. Developers coming from Claude Opus 4.1 will notice the difference, since that model strips them. The same upgrade brings a second case of preserved content: on Claude Opus 5.6, string tool parameters retain leading and trailing newlines, so any tool that matches strings exactly deserves a check.

**Departure.** No other model can use reasoning that Claude Opus 5.6 produced. This holds during a rollback, and it holds during a refusal fallback, where a declined request is retried on a different model. The application should still send the complete history. The API removes the blocks that the receiving model can't read and charges nothing for them. Should the conversation return to Claude Opus 5.6, the model reads its own blocks again.